`tfcompat`, which compares Terraform providers built from checkouts OLD and NEW of anthropics/terraform-provider-anthropic, uses three exit codes.

| Exit code | Meaning |
| --- | --- |
| 0 | Every settable path of OLD was tested, and NEW is no worse. |
| 1 | There are findings. |
| 2 | The tool could not run. |

A path that `tfcompat` was unable to test also leads to exit code 1, because it counts as a finding of kind `uncovered`.